Databricks and Snowflake appear on Anthropic's list of partner platforms for Claude OpenTelemetry traces, and each is described as a control plane. Databricks is a unified AI control plane for observability and evaluation. Snowflake is an agentic control plane with built-in observability and governance. Traces, which record one request in full, can be sent to both from the Claude API and the Anthropic SDK using the OpenTelemetry Protocol (OTLP).